`theme` is the Claude Code setting that selects the color theme of the interface. It is a string, it is listed in `/config` as **Theme**, and it can be placed in a user, project, local, or managed settings file. The default depends on timing. Before you finish first-run setup it is `"auto"`, which matches the terminal's light or dark background. First-run setup saves the theme you pick, and from then on Claude Code uses `"dark"` whenever no value is set.

```json
{
  "theme": "light-daltonized"
}
```